`ANTHROPIC_MODEL` and `ANTHROPIC_DEFAULT_SONNET_MODEL` give two separate ways to make Sonnet the primary model for Claude Code on Amazon Bedrock. With the first, supply a full Sonnet model ID:

```bash
export ANTHROPIC_MODEL='us.anthropic.claude-sonnet-4-6'
```

With the second, set `ANTHROPIC_DEFAULT_SONNET_MODEL` and leave `ANTHROPIC_DEFAULT_OPUS_MODEL` unset. That second route applies to the Invoke API and works only while allowlist enforcement for the Default model is off.